When a reviewer replaces a recommendation in Anthropic's Prior Authorization Review Skill, the change is written down. Claude is told to ask for the new decision, one of APPROVE, DENY or PEND, and for the reason behind the override. The fields `override_applied`, `original_recommendation`, `final_decision`, `override_reason` and `override_date` preserve what happened, and the last is a timestamp from `datetime.now().isoformat()`. The Decision & Notification subskill gathers them in a record named `override_info`:

```python
override_info = {
    "override_applied": True,
    "original_recommendation": "[original]",
    "final_decision": "[new]",
    "override_reason": "[reason]",
    "override_date": datetime.now().isoformat()
}
```